**Extending retention does not bring old messages back**

A book publisher has kept Claude conversations for 90 days all year. An admin now raises the period to two years, and a developer reruns the export hoping to recover editors' chats from last winter. They stay missing.

For local sessions, the conversations on users' machines that the Compliance API serves to Claude Enterprise organizations, changing the custom conversation retention period works in two ways. The endpoints follow the new value at once: as soon as the setting changes, they stop returning activity older than the current period. Storage follows the old value: every captured message is kept for the period in effect when it was captured. Last winter's messages were captured under 90 days and have expired, and a longer period does not restore expired content. Messages captured from now on get two years.